# Questions and answers: plugin executables and instructions in Claude Code

**How can Claude run a plugin's executable by name?**
Claude Code adds the `bin/` directory of each enabled plugin to the `PATH` used by the Bash tool's shell. Any executable in that directory is therefore available to Claude's Bash commands.

**Why is the same executable not found by name in a sandboxed PowerShell command?**
The PowerShell tool receives plugin `bin/` directories on `PATH` only for commands that run outside the Claude Code sandbox. A command running inside the sandbox does not get them.

**Do my permission rules apply when Claude runs such a file through Bash?**
Yes. A Bash command that runs something from a plugin's `bin/` is a tool call, and permission rules cover Claude's tool calls. A call to one of the plugin's MCP tools is a tool call too and is subject to the same rules.

**If a plugin has only skills, commands, and agents, can I skip the review?**
No. A plugin can carry two kinds of content. One kind runs code on your machine with your user privileges: hooks, monitors, mods, MCP and LSP servers, and `bin/` executables. The other kind, made up of skills, commands, and agents, enters Claude's context as instructions. Those instructions influence how Claude uses the tools it already has, so they affect your machine through Claude's actions.

**What should I read in `bin/` before installing?**
Read every file in the directory, since Claude's Bash commands can run any of them once the plugin is enabled.